**Claude 3.5 Sonnet as judge: partly right answers**

Acting as judge in the end-to-end evaluation of the Claude Cookbook guide on Retrieval Augmented Generation (July 2, 2024), Claude 3.5 Sonnet marked a partly right answer as incorrect when it omitted a critical item or substituted a different one. In one case the reference required the fields "index" and "delta", with type and text nested inside "delta". The generated answer gave "type" and "text" as the required fields, and the judge rejected it.